Good ideas that fall outside a spec's scope can be recorded in a "parking lot" instead of being added to the work. Separately, a finished or evolving spec can be checked against the problem statement it started from, to confirm that every part serves that problem. Both practices are recommended as protection against scope creep by write-spec, a skill in Anthropic's product-management plugin.